**The operator service account in Linked billing**

Linked billing, part of the Claude Platform OAuth beta on the Claude API, lets the customers of your product pay for their Claude usage through their own Claude organization. You register the product as an OAuth app in the Claude Console, and your back end needs an identity that is allowed to charge those customers.

That identity is a service account, a non-human account that belongs to your Claude organization. Your back end calls the Claude API as this account. One service account is named as the app's operator, and no other account can bill the customers who have linked to the app.

The operator can bill by two routes. On the first, the back end presents the operator's own credential and names the customer's user profile. On the second, the back end presents an OAuth access token that belongs to one customer. Such a token counts as the operator account, but its reach is narrower: it can bill that one customer only.

Two kinds of proof are involved, and they are configured separately:

| Mechanism | What it does |
| --- | --- |
| Client authentication | Proves that a request to `auth.claude.com`, Anthropic's authorization server, comes from your app |
| The service account's federation rule | Lets your back end call the Claude API as the service account |

Setting up one does not set up the other.

Operators are not shared between apps. If your organization has several OAuth apps, each needs a service account that isn't already the operator of another. Create the account and its federation rule first. Then open the app's **Client authentication** tab, select the account under **Operator service account**, and click **Save**.